Supported models for the SDK browser and computer toolsets, which are in beta in Anthropic's Python and TypeScript SDKs, number fourteen. By family:

- Fable: `claude-fable-5-2`, `claude-fable-5-1`, `claude-fable-5`
- Mythos: `claude-mythos-5-2`, `claude-mythos-5-1`, `claude-mythos-5`
- Opus: `claude-opus-5-6`, `claude-opus-5-5`, `claude-opus-5`, `claude-opus-4-8`
- Sonnet: `claude-sonnet-5-6`, `claude-sonnet-5-5`, `claude-sonnet-5`
- Haiku: `claude-haiku-5-5`

The list is the same whether the agent works in a web browser or on a desktop.